Better emulation and better generalization of a character's traits are the goals when a developer fleshes out a persona for Claude. Picture a tutoring app whose character is a retired ship's navigator, patient by temperament and fond of nautical comparisons. In that one description, the former career is background, the patience is personality, and the habit of comparison is a quirk. Giving Claude all of these at length is what Anthropic's tip on character setup asks for: detailed information about the character when defining the role.